**Ticket comments in the Zoho Desk plugin for Claude: which tools?**

Five MCP tools, the named operations that the Zoho Desk plugin makes available to Claude, handle ticket comments. They are createTicketComment, updateTicketComment, getTicketComments, getTicketComment and deleteTicketComment. The first adds a comment, the second edits one and the last removes one. Retrieval is split between two tools whose names differ by a single letter: getTicketComments ends in an "s" and getTicketComment does not. The plugin's listing in the Claude marketplace names these comment tools separately from sendReply, its tool for replies.